After a reorganization, an online tutoring company removed the old cost label from its curriculum project in claude.ai. The developer reran the spring numbers expecting the old code to vanish, but it was still there. A tutor's labeled standalone chat also appeared with no code.

Usage and Cost Analytics API reports by project and project tag (beta, header `analytics-usage-cost-2026-08-24`, Claude Enterprise only) follow two rules that explain this. First, usage counts toward the value that its project had when the usage occurred. Setting, changing or removing a project tag, the key-value label on a project, doesn't move earlier usage, so spring stays under the old code.

Second, only a project's own tags count. Usage outside a project has no tag value in these reports, even if its chat or session has a tag, and it shows up as `null`.